Enforcement is tied to an organization's prompt activity: once it hits Anthropic's violation rate thresholds, action follows. That rule reaches research groups funded with free API credits from the AI for Science Program, including groups whose work consists of red-teaming or jailbreaking Claude. The group responsible for acting is Anthropic's Trust & Safety team, which applies its ordinary enforcement procedures to program participants with no special track for safety research.